**When a feature counts as complete in an agent's progress log**

Finished code is not the threshold for checking off a feature. The threshold is an end-to-end verification showing that the feature works, and the agent handles features singly instead of several at once. The purpose is accuracy: later sessions resume from the progress log stored in memory files, so its entries have to stay true between sessions. This rule is the key principle of the multisession software development pattern, which relies on the memory tool of the Claude API to carry project state forward.